**Q: I assumed the Ableton Knowledge plugin sends my search queries off to a server somewhere. Is that how it works?**

Not according to its listing in the Claude marketplace. The privacy note for Ableton Knowledge, the experimental plugin that lets Claude search material about Ableton products, says that all searches run locally on your machine. It adds that the tool "does not make any network requests or API calls beyond what Claude makes itself."

Keep the last part of that sentence in view. The claim covers the plugin's own behavior: the searching happens on your computer, and the plugin adds no network traffic of its own. Whatever requests Claude itself makes are outside the claim.